Left alone overnight, a patent-search agent at a small engineering consultancy kept following citations until morning. Its developer now runs a side script that estimates spending and tries to kill the job in time, and she would like the platform to do the stopping.

Claude Managed Agents (beta) has this built in. A session is one agent instance running in an environment, and the create call accepts an optional `budget` object that acts as a hard ceiling on that session's list cost. The platform prices everything the session consumes at public list rates and keeps a running total. Once the total reaches `max_list_cost`, the session issues no new model requests.

```python
session = client.beta.sessions.create(
    agent=agent.id,
    environment_id=environment.id,
    budget={
        "type": "limit",
        "max_list_cost": {"amount": "800", "currency": "USD"},
    },
)
```

In this Python call the amount is in cents, so `"800"` caps the search at $8.